**A November 2026 session had no project at first and now lives in a `chan_` project. Where is its early usage, and under which tag?**

In the rows with no project. Claude Platform's usage and cost analytics API (beta) can list unassigned usage from before December 15, 2026 (UTC) under the project that its session had when the data was last calculated, but only if that project's ID starts with `claude_proj_`. A `chan_` ID, which belongs to an upgraded project, doesn't qualify.

If a recalculation does move such usage into a project, its tag value becomes the one that the new project had when the usage occurred. A project tagged `CC-4410` in November contributes `CC-4410` to November usage, even if the tag has a different value today.